**Briefing: T-Mobile's use of Claude in software engineering**

*The document.* On December 17, 2026, Anthropic published "How T-Mobile uses Claude to reimagine the customer experience" on claude.com. The article was filed under the Enterprise category, with Claude Code as the featured product. It described how T-Mobile had expanded its use of Claude across its software engineering teams, giving Claude a growing role across the software development lifecycle.

*The company.* T-Mobile serves more than 140 million customers, according to the article. At the time of publication it was modernizing its technology, bringing more engineering in-house, and asking Claude to help its teams design, build, test, and improve software.

*An example of the work.* In one case the article recounts, T-Mobile had Claude map one of its most complex systems over a single weekend. In that case Claude also proposed fixes for problems that customers had recently experienced.

*Oversight.* The article states that human expertise remains central to T-Mobile's engineering as AI becomes more deeply integrated into it. Engineers review and validate code that AI generates, they assess proposed fixes, and they make the decisions about what moves into production. Before it expanded Claude's use across its software engineering teams, T-Mobile also completed security and governance reviews.